Skills that a SessionStart hook writes to `~/.claude/skills/` or `.claude/skills/` can be absent at the first prompt of a Claude Code session. The cause is ordering: Claude Code usually discovers skills while SessionStart hooks are still unfinished. A hook fixes this by asking for another scan of the skill and command directories, performed once all SessionStart hooks are done. The request is the boolean `reloadSkills` with the value `true`:

```bash
echo '{"hookSpecificOutput": {"hookEventName": "SessionStart", "reloadSkills": true}}'
```